**Q: Where does the gateway executable come from for Claude apps gateway on AWS with Terraform?**

A: It is the Claude Code release binary, which includes the `gateway` subcommand. The deployment in `examples/gateway/aws/terraform` of anthropics/claude-code expects the prebuilt linux-x64 `claude` binary to be at `../claude`, meaning in the `aws/` directory one level above `terraform/`. Putting it there is a prerequisite that you handle before deploying.

For a checksum-verified fetch of the binary, look at the download path in the example's `setup.sh` script that uses `DIST_URL` and `DIST_SHA256`.